An install count of 438,525 was displayed on one plugin listing in the claude.com marketplace. The plugin in question reviews pull requests automatically, with five independent reviewer agents working in parallel and only high-confidence issues posted to GitHub as comments. Its name is Code Review, and it is launched with the `/code-review` command.